A car-rental bot on `claude-opus-4-8` lists all its tools at the start of the chat to protect the prompt cache. Testers notice that `extend_rental` is available on the very first turn, before any booking has been looked up.

That is the default for mid-conversation tool changes in the Messages API (beta; header `inline-tools-2026-09-15` or `mid-conversation-tool-changes-2026-07-01`, by platform): every tool declared in `tools` is offered to the model from the start of the conversation. The exception is a tool declared with `defer_loading: true`, which stays withheld until a `tool_addition` block surfaces it.

The developer sets `defer_loading: true` on the `extend_rental` entry in `tools`, then appends this message once a booking is found:

```json
{
  "role": "system",
  "content": [
    {
      "type": "tool_addition",
      "tool": {"type": "tool_reference", "name": "extend_rental"}
    }
  ]
}
```